Claude Opus 5.6, model ID `claude-opus-5-6`, answers requests on Claude Models on Google Cloud (Google managed) only when the calling Google Cloud project meets one of two conditions. The project can have data sharing turned on, or it can have zero data retention approved for Claude Opus 5.6. Either one is enough. In a project with neither, requests to this model come back as a 403 error. The condition belongs to the project, so it covers every Claude Opus 5.6 request, whether an Anthropic SDK or cURL sends it.